**Runbook: trialling an output-length directive in a latency-bound Claude product**

Use this when a Claude API application streams its replies, users are sensitive to waiting, and an eval exists to measure quality.

**1. Confirm that the lever deserves priority.** Output tokens drive two things at once. They are billed, and streamed tokens are what a user perceives as latency. A latency-bound product should therefore rank output-token prompting higher than a cost-only search would.

**2. Set expectations from the evidence available.** One customer self-reported output tokens falling about 11% with quality flat or up. That is a practitioner's report and no benchmark stands behind it, so your own eval has to supply the number you rely on.

**3. Run the directive as the only change in the round.** Record per-case cost, the quality score and median reply length for both the current prompt and the variant.

**4. Read the cost figure itself, even when behavior moves as planned.** In one measurement, a 650-character directive shifted behavior precisely as forecast and cost still came out level. The directive travelled with every request, and its tokens consumed the whole saving.

**5. Present a brevity cap as a choice.** A cap on reply length saves money because replies get shorter, and that can lower their quality. Report the median reply-length change next to the saving and let the product's owner decide whether the trade is acceptable.